Logs from a basketball scouting tool kept showing "review 0 began" for the first draft of every player report, and the developer filed it as a counting bug.

The number is correct. In Claude Managed Agents (beta), a session working toward an outcome (a task and rubric sent with `user.define_outcome`) emits `span.outcome_evaluation_start` when the grader begins scoring an iteration. The payload includes `outcome_id`, the server-assigned ID of the outcome, and `iteration`, which is 0-indexed. The first scoring pass is therefore iteration 0, the second is iteration 1, and so on.

For logs that scouts will read, add one. This Python handler receives the event's JSON as a dictionary:

```python
def log_review_start(event):
    if event["type"] == "span.outcome_evaluation_start":
        number = event["iteration"] + 1
        print(f"{event['outcome_id']}: review {number} began")
```

The event marks only the beginning of scoring. The verdict comes later, in `span.outcome_evaluation_end`.